**When a Code session runs over SSH, where on the remote machine does it look for AWS files? I figured it would just fall back to `default` in `~/.aws`.**

It never takes `default` from there. In Claude Desktop on 3P (third-party inference), Code sessions over SSH read the AWS files from the same folder as `inferenceBedrockAwsDir` (**AWS config directory**), located under the user's home folder on the host. A launcher is needed in two cases:

- The configured folder is not inside the home folder on the local computer.
- `inferenceBedrockProfile` is unset and the folder is `~/.aws`. An unset profile name means that the `default` profile is used, but never from `~/.aws`.

The Bedrock Mantle provider ignores both `inferenceBedrockAwsDir` and `inferenceBedrockProfile`.